Whether an Anthropic organization has the Compliance API turned on can be managed as code with Terraform. The tool for it is the Anthropic Terraform provider (GitHub repository anthropics/terraform-provider-anthropic, currently in public beta), and the resource that represents this organization setting is named `anthropic_compliance_settings`.